Viktor's team uses Claude Code through Amazon Bedrock and keeps its code on bitbucket.org. He saved a valid token and still can't get Claude to send his branch to the host, so he suspects the token is broken.

The token isn't the cause. On gitlab.com, bitbucket.org, and Azure DevOps, Claude Code's `/ship` command, which gets a pull request ready to merge, doesn't push for anyone using one of these:

- a Claude API key
- a cloud provider such as Amazon Bedrock
- a Claude apps gateway
- a HIPAA-ready organization

Such sessions can still get a review and a limited watch, where a watch is Claude's ongoing checking of the pull request. Viktor has to push the branch himself. GitHub differs: there, everyone who has `/ship` gets the commit, push, and replies.